A factory dashboard calls the Claude API from an older server with hand-tuned encryption settings. Its operator heard that the certificates are changing and wants to learn today whether connections will still succeed.

The certificates for `api.anthropic.com`, `platform.claude.com`, and `claude.ai` are switching to keys on the P-384 curve, and a test target is available. The address `https://code.claude.com/docs` uses P-384. Request it through the same client, the same proxy, and the same TLS settings that carry Claude traffic. Loading it in a laptop browser would test a different setup.

If the TLS handshake, the negotiation that opens a secure connection, fails with something like `wrong curve`, there are two fixes. Enabling TLS 1.3 is the recommended one. Enabling the P-384 curve, listed as `secp384r1`, is the other. Leave existing versions and curves on.